# Review: an SSH link for the team wiki

A developer proposed posting this link so that teammates could open Claude Desktop's new-session page on the shared build machine. SSH links of this kind start with `claude://code/new` and work in Claude Desktop v2.110.0 or later.

```text
claude://code/new?ssh_host=sam@buildbox&ssh_folder=srv/payments
```

**Comment 1: the username.** `ssh_host` accepts either `host` or `user@host`, in the same form as Desktop's **SSH host** field, so `sam@` is valid syntax. It is wrong for this audience, though. The link is for the whole team, and dropping the username lets each person log in under their own account.

**Comment 2: the alias.** `buildbox` is an alias defined in the author's `~/.ssh/config`. An alias resolves only for users whose own SSH config contains that entry, so teammates without it can't use the link. Write the host name, `build.example.com`, instead.

**Comment 3: the folder.** `srv/payments` doesn't fit the allowed forms. The `ssh_folder` value names a folder on the remote machine and has to start with `/` or `~/`, or be exactly `~`. Here the intended folder is `/srv/payments`.

**Comment 4: missing parameters.** The link has no `ssh_port` and no `q`, and that needs no change. Of the four parameters, `ssh_host`, `ssh_port`, `ssh_folder` and `q`, only `ssh_host` has to be present.

The approved version:

```text
claude://code/new?ssh_host=build.example.com&ssh_folder=/srv/payments
```